**Whether tests must be ready for the review meeting**

Mei is planning the weeks before the Core Maintainers formally consider her Model Context Protocol (MCP) transport proposal. She has a working prototype and is deciding whether to postpone the review until the protocol tests are written too.

She does not have to wait. For a Specification Enhancement Proposal (SEP), writing the conformance scenario before Core Maintainer review is encouraged, but it is not required. The conformance scenario is a test in the MCP conformance repository, tagged with the SEP number.

The hard deadline comes later. If her SEP is Standards Track and introduces or modifies observable protocol behavior, it cannot reach `final` until the scenario exists and passes against the SEP's reference implementation. Mei can write the scenario early if time allows, or go to review without it and finish it afterward.